**Total request time is already 50 minutes. Do I still care about the idle timer?**

*Self-hosted Claude Managed Agents, proxy in front, Files API on. Idle is at 120 seconds.*

You do, because it's a separate requirement. A proxy that carries `POST /v1/files`, the upload endpoint of the Files API (in preview on self-hosted servers), needs an idle timeout longer than 10 minutes. Your 120 seconds is far below that, and a value of exactly 10 minutes doesn't meet the requirement either. Keep the 50-minute allowance for the whole request as you have it, and confirm the remaining two settings for that endpoint: 500 MB bodies are allowed, and buffering is off.